**Q: My understanding is that the final report in the initiating-coverage skill mostly reuses the earlier company research instead of writing it again. Is that right?**

Yes. In the initiating-coverage skill from Anthropic's anthropics/financial-services repository, Task 1 produces a company research document of 6-8K words, and Task 5 assembles the final report. The Task 5 reference lists rewriting that material as a pitfall and tells Claude to use it almost verbatim, only reformatting it and adding charts. New writing effort is meant to go to the quantitative parts of the report: projections, scenarios and valuation.